**Q: I keep seeing BlackRock mentioned alongside Anthropic's product for wealth advisors. What does BlackRock say it's trying to get out of that work?**

A: In a statement on Anthropic's Claude for Financial Advisors page, BlackRock calls its work with Anthropic "an important step in our broader effort to bring BlackRock's portfolio intelligence and asset allocation expertise to more advisors." The route it describes is making its "institutional-quality portfolio analytics" more accessible. BlackRock says that this should help advisors scale their business, build better portfolios and spend more time focused on client relationships. It frames the effort as a response to advisors facing increasingly complex client needs and an accelerating pace of change across markets and technology.